Keeping an unconfirmed part model from pricing a job is the reason one handoff contract in the claude-for-manufacturing plugin leaves out hours, rates and prices altogether. In the contract's words, hours taken from a model that nobody has confirmed amount to "a guess with a decimal point". Hours are therefore worked out later, by the `quote-build` skill, once Gate 3 has passed. The contract built this way is the geometry estimate, which describes the part and stops short of any hours column.